An office manager at a plumbing firm keeps leaving notes for her boss that say things like "supplier bill looks high." He never acts on them. She wants to know how a mismatch should be written up so that it gets read.

The ap-processor skill in Anthropic's small-business plugin has a fixed recipe for exceptions, its term for bills and records that fail to match. Claude states the vendor, the invoice number, both numbers being compared, and the dollar impact. The skill's reason is short: "Vague exceptions get ignored."

Its sample wording for a price above the purchase order (PO) shows all four parts:

> Ferguson inv 88231, line 2: billed USD 1,240 per unit, PO says USD 1,160. Two units. USD 160 over.

The vendor is Ferguson, the invoice is 88231, the two prices sit side by side, and the impact is USD 160.